**Ending a V2 session on TypeScript older than 5.2**

A project whose TypeScript version predates 5.2 cannot rely on `await using` to close a session automatically, and the same goes for one where that syntax brings compatibility issues. In the TypeScript Agent SDK's V2 session API, found in 0.2.x and removed in 0.3.142, such a project ends the session itself once the work is done. It declares the session with `const` and finishes with `session.close()`:

```typescript
const session = unstable_v2_createSession({ model: "claude-opus-4-7" });
await session.send("Hello!");
for await (const msg of session.stream()) {
  // read the response
}
session.close();
```

This approach is known as manual cleanup.